**What the Anthropic Go SDK does when you specify nothing**

Defaults decide much of a Go program's behavior against the Claude API. They fall into three groups.

The first concerns multipart uploads, whose parameters are typed `io.Reader`. Left alone, the SDK sends an empty file name unless the reader offers a `Filename()` or `Name()` method, and labels the content `application/octet-stream` unless the reader has a `ContentType()` method. Files from `os.Open()` do have `Name()`, so one passed directly is sent under the part of its path after the final `/`. To choose both values, wrap the reader as in `anthropic.File(file, "custom-name.json", "application/json")`: reader first, then file name, then content type.

The second group is time. Each attempt at a request, as opposed to the call as a whole, is subject to two limits. A non-streaming Messages attempt times out at 10 minutes, and the default HTTP client gives any request at most 10 minutes to produce response headers. Streams have no default cap on total length from either rule. Once started, a stream fails after 5 minutes without data, a figure adjustable with `option.WithStreamIdleTimeout()` on the client or request, where `0` means no limit. Bounding an entire streaming call takes a context with a timeout.

The third group is retrying. Some create methods, `client.Beta.Agents.New()` among them, are retried in exactly two situations: a 429 Too Many Requests response, or a failure to connect that kept the request from being sent. The API has processed nothing in either case, so no second resource can appear. Any other error goes straight back to the caller, and a response header of `x-should-retry: true` does not change that.